Artifacts and file creation are two different Claude capabilities. An artifact is an output such as a doc, deck, design or dashboard that opens and updates right in Claude and is shared by link. File creation produces downloadable Word documents, Excel spreadsheets, PowerPoint presentations and PDF files. The practical difference is where the work lives: an artifact is used and refined inside Claude, while file creation hands the user a file to download and open in other apps.